**Q: I'm new to skills and saw that the MacCoss Lab's Brendan MacLean has one for project orientation and one for version control. What does each actually do?**

They cover two different kinds of project knowledge for Skyline, the open source protein analysis software that MacLean maintains as principal developer at the University of Washington. His skyline-development skill orients Claude to the Skyline project and to its documentation. His version-control skill encodes the conventions specific to the project for commits and PRs (pull requests). Both are skills in the sense of the open format for giving agents capabilities and expertise, both are among the ones he uses most with Claude Code, and, like his other skills, they point into a central documentation knowledgebase rather than duplicating its content.